**Is anything listening on the queue?**

A count of 1 or more polling workers is the sign that your process has reached its Claude Managed Agents self-hosted environment (beta). The check happens away from the worker host, on your own machine. On the Claude API it uses the Claude API key in `ANTHROPIC_API_KEY`, and the worker's environment key is the wrong credential for it. The Python SDK returns the count as `workers_polling` from `client.beta.environments.work.stats`, given the environment ID:

```python
client = anthropic.Anthropic()

stats = client.beta.environments.work.stats(environment_id)
print(stats.workers_polling >= 1)
```